After pushing shared Claude instructions to forty workstations, a junior sysadmin has no idea whether the app picked them up. He'd like a quick check before announcing the rollout.

What he deployed are enterprise skills, which are installed once on a machine for all its users, and Claude Desktop's Code tab offers a simple test. He uses a skill whose frontmatter, the header of its `SKILL.md` file, sets only `name` and `description`:

```yaml
---
name: rollout-check
description: Confirms that enterprise skills load
---
```

With that skill at the enterprise path for the machine's platform, he starts a new session and sends a message. Then he types `/` and the first letters of the name, such as `/roll`, in the prompt box. When skills are loading, `rollout-check` appears in the list. For an SSH session, the test skill goes on the remote host.